**Q: Can Claude Science send jobs to our cluster? Can IT limit which hosts it reaches?**

Yes to both. From inside a session, the Claude Science agent can dispatch jobs to three kinds of target: an SSH host, a SLURM cluster, or a serverless GPU account that the user supplies. For SLURM, the batch directives are written automatically.

Dispatch targets go through the same human-approval broker that gates other actions in Claude Science, such as code execution and network grants. Because the broker gates these targets, Research IT can restrict which hosts a given group's install is permitted to reach.